**Channel removal in Claude Tag: when it fits**

Channel removal, available through the beta Claude Tag API for Claude Enterprise organizations, suits two situations: a Slack channel that used Claude is being retired, or the channel's sessions or memory are no longer needed. Two nearby goals call for other operations. Keeping Claude out of a channel is done by changing the channel's settings to turn Claude off. Clearing the settings while preserving sessions and memory is done with a channel reset.